At a museum audio-guide company, one teammate prefers clicking through a web interface and another prefers Python. They are deciding how to create a Google Cloud Storage bucket for Claude's safety records.

Customer-owned storage in Enterprise Frontier Safeguards (EFS, in beta) supports both. In the Claude Console, the steps are to download a Terraform file, apply it and test the result. With the Admin API there are four: register the bucket, download the Terraform file, apply it and activate the bucket. Only registration and activation go through the API, and the file still comes from the Claude Console.

Registration in the Python SDK uses an access token with the `org:admin` scope:

```python
client = anthropic.Anthropic()

storage = client.beta.organization.external_storage.create(
    display_name="Claude retention",
    provider_config={
        "type": "gcp",
        "project_number": "123456789012",
        "bucket_name": "acme-claude-retention",
        "region": "us-east5",
    },
)
```

This call creates Anthropic's record of the bucket, called an External Storage, and nothing in Google Cloud.